**Limits of dev container protection with `--dangerously-skip-permissions`**

A dev container, the isolated Docker environment in which Claude Code can run, offers substantial protection, yet it is not immune to every attack. The flag `--dangerously-skip-permissions` marks one clear limit. When Claude Code is executed with it, the container does not prevent a malicious project from exfiltrating whatever is accessible inside the container. That includes the Claude Code credentials kept in `~/.claude`. For this reason, use dev containers only when developing with repositories you trust, and monitor what Claude does during its sessions.